Delete Connector Request Block, a method of the beta Connectors API in the Claude API, has one effect: the organization's block on requests for a directory connector is removed, so members can ask for it again. Everything else stays as it was. Members who were waiting on the connector keep waiting, and the connector is not enabled by the call. The method is `DELETE /v1/organizations/connector_request_blocks/{directory_connector_id}`, and it is available only to Claude Enterprise organizations that do not have HIPAA readiness enabled.